**Q: The Chief of Staff agent in the agent-sdk-workshop already has a verifier checking its briefings by default, doesn't it?**

It doesn't. The starting config of the Chief of Staff breakout in Anthropic's agent-sdk-workshop enables only two sub-agents, `summarizer` and `writer`. The `verifier` sub-agent is one you add yourself through the component selection in `config.py`. The workshop proposes this as an experiment with a specific question attached: does the agent catch itself when it is about to put something in a briefing that contradicts the documents? The answer is left for you to observe. Add `verifier`, rerun the agent with `./workshop breakout chief-of-staff` from the repo root, and compare the briefing against the mock documents.